**Q: We'll have customers on both AWS and Google Cloud. In Python, do I need two different methods to register their EFS buckets?**

One method covers both. For Enterprise Frontier Safeguards (EFS), this Anthropic Python SDK call registers a customer's Amazon S3 bucket through the Admin API:

```python
client = anthropic.Anthropic()

storage = client.beta.organization.external_storage.create(
    display_name="Example Co retention",
    user_profile_id="uprof_011CZkZCu8hGbp5mYRQgUmz9",
    provider_config={
        "type": "aws",
        "account_id": "444455556666",
        "bucket_name": "exampleco-claude-retention",
        "region": "us-east-1",
    },
)

print(f"id: {storage.id}")
print(f"status: {storage.status.type}")
```

The result exposes `storage.id` and `storage.status.type`. For Google Cloud Storage, send the same request and replace `provider_config` with the `gcp` one. That field is `providerConfig` in Java and PHP and `ProviderConfig` in C# and Go. Always set `user_profile_id`, because it can't be added later.